**Q: What conditions go in the trust policy of the IAM role for Claude Security scans on Bedrock?**

Create a role for the Claude Security GitHub Action's job alone, have it trust the GitHub OIDC provider, and require three `StringEquals` conditions. Every key begins with `token.actions.githubusercontent.com:`.

- `aud`: `sts.amazonaws.com`.
- `repository_id`: the repository's numeric ID.
- `sub`: each full OIDC subject, meaning `<subject>:pull_request`, plus `<subject>:ref:refs/heads/<branch>` for each branch of a scheduled or manual scan.

Here `<subject>` is the repository's subject prefix, assuming GitHub's default subject template. The first command below prints it, and the second prints the owner ID and then the repository ID. Save the finished role's ARN in the variable `AWS_ROLE_TO_ASSUME`.

```bash
gh api repos/OWNER/REPO/actions/oidc/customization/sub --jq .sub_claim_prefix
gh api repos/OWNER/REPO --jq '.owner.id, .id'
```